**Leaving an attached session in the middle of an overlay answer**

A user attached to a background session from Claude Code's agent view (research preview) may want to step away while an overlay is still partway through its answer. Claude Code v2.1.257 allowed this: pressing `←` detached from the conversation, and the next time the user attached, the overlay came back open. The overlay in question is the one for `/btw`. On versions before v2.1.257, having the `/btw` overlay open meant that `←` did not detach.